**Q: To give someone a skill in the Zoom Contact Center API, I POST to `/contact_center/skills/{skillId}/users`, correct?**

No. In the endpoint inventory from the Zoom plugin in Anthropic's knowledge-work-plugins repository, that path has only a GET operation, `listSkillUsers`, which lists the users who have a given skill. Assigning and unassigning happen on the user's path:

```
GET    /contact_center/users/{userId}/skills            (ListAUserSkills)
POST   /contact_center/users/{userId}/skills            (assignSkills)
DELETE /contact_center/users/{userId}/skills/{skillId}  (deleteASkill)
```

GET lists a user's skills, POST assigns skills to that user, and DELETE with a `{skillId}` unassigns one skill. Despite its name, the operation `deleteASkill` is summarized as "Unassign user's skill".